Three variations on the standard AWS KMS setup for Claude's customer-managed encryption keys (CMEK) are all handled in the same place. To confine the key to certain workspaces, their compartment IDs are listed. To reuse a key the AWS account already holds, its policy is swapped for the CMEK one. To make that swap on a key that is already protecting Claude data, an additional statement is included. Each of these is an edit to the key policy.